**Am I right that a Zoom Video SDK for Windows app should try subscribing again when a participant turns their camera on or off?**

Yes. In the event-driven pattern from the Zoom plugin's `video-sdk/windows` skill, `onUserVideoStatusChanged` re-subscribes to each listed user when their video status changes, and it skips the current user just as `onUserJoin` does:

```cpp
void onUserVideoStatusChanged(IZoomVideoSDKVideoHelper*, 
                              IVideoSDKVector<IZoomVideoSDKUser*>* userList) override {
    IZoomVideoSDKUser* myself = sdk->getSessionInfo()->getMyself();
    for (int i = 0; i < userList->GetCount(); i++) {
        IZoomVideoSDKUser* user = userList->GetItem(i);
        if (user != myself) {
            SubscribeToUser(user);
        }
    }
}
```

The first parameter here is an `IZoomVideoSDKVideoHelper*`, whereas `onUserJoin` receives an `IZoomVideoSDKUserHelper*`. `SubscribeToUser` is the class's own helper for subscribing to a user's canvas.